ai-visibility-entity-mentions is part of AI Visibility - Automations.app, a plugin of 14 skills listed in the Claude marketplace on claude.com. The listing gives it two jobs. It classifies entity mentions, and it distinguishes shortlist inclusion from incidental matches. The plugin's broader subject is sampled answer visibility across AI assistants, including brand mentions, citations and recommendations.